**`TodoWrite` input and output in the Python Agent SDK**

`TodoWrite` updates a todo list in the Claude Agent SDK for Python. Its input is a `todos` list:

```python
{
    "todos": [
        {
            "content": str,  # The task description
            "status": "pending" | "in_progress" | "completed",
            "activeForm": str,  # Active form of the description
        }
    ]
}
```

The output has `oldTodos`, the list before the update, and `newTodos`, the list after it, with items carrying the same three fields. Claude Code provides `TodoWrite` instead of the Task tools when `CLAUDE_CODE_ENABLE_TASKS=0` is set. From v2.1.268, default availability covers only Claude Opus 4.7, Claude Sonnet 4.6, Claude Haiku 4.5 and earlier models; others need an opt-in.